**Q: One of my customers keeps adding seats, and their team just started using features they'd never touched. I'm guessing the Common Room plugin would read both of those as expansion cues. Am I right?**

Yes. The signals guide in the Common Room plugin's account-research skill lists both as product signals, its 1st-party category, and ties both to expansion. A rising number of active seats is read as expansion within the account, which makes it an opportunity for outreach. Feature adoption, meaning new features being used, is read as product engagement getting deeper, and the guide calls that "good for expansion talk". So seat growth gives you a reason to get in touch, and new feature use supports a conversation about expanding.